**Searching without knowing the sector's vocabulary**

Hana manages a grocery co-op in Seattle and wants partners for donating surplus food. She doesn't know how the nonprofit world labels such work, so her keyword guesses keep missing.

With the Candid connector, in beta on paid Claude plans, an everyday description is enough. The connector uses AI to identify relevant terms from Candid's Philanthropy Classification System, the taxonomy that Candid provides, based on what the user describes. Hana can write:

```
Find nonprofits working on food access in Seattle that are highly transparent.
```

Claude identifies the geographic area and the relevant taxonomy terms, then filters by location, subject, and transparency seals. Those seals are Candid's four levels, from Bronze for basic core information to Platinum for the most comprehensive information.